**Q: Slash commands in the Brand Voice plugin? What does each one do?**

The Brand Voice plugin in the Claude marketplace provides three commands:

- `/discover-brand` searches connected platforms for brand materials and produces a discovery report.
- `/generate-guidelines` generates brand voice guidelines from documents, transcripts, discovery reports or any combination of them.
- `/enforce-voice` applies brand guidelines to content creation.

A discovery report is the output of `/discover-brand` and also one of the inputs that `/generate-guidelines` accepts. It is one option among several, since guidelines can also be generated from documents or transcripts.